**A workspace-wide default for Claude, starting from a Slack ID**

Channels without their own value follow the Slack workspace, so enabling Claude on the workspace switches it on in all of them. In Terraform, the Claude Tag workspace resource is addressed by an `slws_` ID, which a data source can find from an ID such as `T01ABCD2EFG`.

```hcl
data "anthropic_beta_claude_tag_slack_workspace" "main" {
  find_one_by = {
    slack_workspace_id = "T01ABCD2EFG"
  }
}

resource "anthropic_beta_claude_tag_slack_workspace" "main" {
  id = data.anthropic_beta_claude_tag_slack_workspace.main.id

  settings = {
    enabled = true
  }
}
```

Stored settings missing from `settings` are lost on the first apply. Both blocks rely on the beta Claude Tag API for Claude Enterprise and share the type name `anthropic_beta_claude_tag_slack_workspace`.